`BetaAcademyEnrollment` is the object that stands for an Academy Enrollment in the Claude API's beta organization endpoints. The API reference describes it as "One member's record in one Claude Academy course." Each enrollment therefore concerns a single member of the organization and a single course, and it shows that member's progress in that course.